**Q: Did the Tahoe Lead Removal Project just go with Claude without trying any other AI model?**

It did try others. Organizer Evan Dreyer reported in Anthropic's case study: "When I tried other models, the quality was much lower, especially when it came to report creation. It wasn't even close." That comparison is Dreyer's own judgment from his experience on the project. The case study says the team chose Claude for two reasons: its ability to process large volumes of technical content, and its ability to provide reliable analysis for stakeholder communications.